# Review comments on a draft vendor summary

A colleague drafted one-line descriptions of several Claude Compliance API integrations, the partner products that monitor Claude activity for Claude Enterprise plans and Claude Platform customers. Four lines needed correction.

**Draft:** "KnowBe4 Agent Risk Manager is generally available and needs an endpoint install."
**Comment:** Both claims are wrong. General availability is planned for November 2026, and there is no on-device software to deploy. The line should also say what the product does: it inventories AI agents and Claude usage, maps activity to its human, system or agent source, and detects risks such as excessive agency, unbounded consumption, prompt injection and sensitive information disclosure.

**Draft:** "eSentire Atlas is a dashboard that our analysts staff."
**Comment:** Atlas is a managed service, running detection and response for Claude usage 24/7. eSentire itself investigates and responds to threats and policy violations for its customers, after correlating Claude activity events and conversation content with endpoint, identity and cloud telemetry.

**Draft:** "Hadrius is a general security operations tool."
**Comment:** Hadrius is agentic compliance infrastructure for SEC- and FINRA-regulated firms. It captures Claude conversations and activity in a compliant books-and-records archive with automated surveillance, so that advisers and broker-dealers can use Claude and still satisfy recordkeeping and supervision obligations.

**Draft:** "Grip Security archives chats."
**Comment:** Replace this with what Grip's integration delivers for Claude: SSPM (SaaS security posture management) checks, remediation and AI agent visibility.

**General note:** Add a sentence on setup for Claude Enterprise. The Primary Owner enables the Compliance API, an access key is created, and the instance is then connected to the chosen platform.